A beekeeping supply cooperative finds a free, community-hosted inventory server online and connects it to its restocking agent. The confirmation prompts feel tedious, so the developer plans to switch checks off, reasoning that the server's current read-only tools are harmless.

Two properties of Claude Managed Agents (beta) argue against it. First, the `always_allow` permission policy runs calls with no check at all, so it belongs only on an MCP server (an external server that supplies tools) that you trust. Second, a policy in the `mcp_toolset` entry's `default_config.permission_policy` covers the server's tools, including any that it adds later. A new tool published next month would run unchecked too.

For a server run by strangers, `always_ask` makes each call wait for approval, and `auto` has the platform's server allow, deny, or ask per call.